`cma-server check-gateway`, which sends valid and invalid agent identity tokens to an MCP gateway in self-hosted Claude Managed Agents, prints one line per request along with the gateway's answer. After those lines, a successful run prints a line beginning `check-gateway: PASS` and exits with code `0`. A failed run exits with code `1` and describes the problem on a line beginning `check-gateway:`.